A developer who wants to know which Claude Code automations suit a particular project can have the codebase analyzed and receive tailored recommendations. The analysis covers how the project is structured, what it depends on and which patterns appear in it, and it leads to suggestions for the most valuable integrations. The plugin that does this work is Claude Code Setup, which appears in the Claude marketplace on claude.com.